A bike shop's gearing advisor asks Claude Sonnet 4.6 to compare drivetrain setups, capping the reasoning at 10,000 tokens. The owner's developer wants the smallest possible diff that gets rid of the cap while staying on this model.

The cap is extended thinking, deprecated on Claude Sonnet 4.6. With the Anthropic Python SDK it looks like this:

```python
response = client.messages.create(
    model="claude-sonnet-4-6",
    max_tokens=16000,
    thinking={"type": "enabled", "budget_tokens": 10000},
    messages=[{"role": "user", "content": prompt}],
)
```

Adaptive thinking replaces it, with an effort level setting the depth:

```python
response = client.messages.create(
    model="claude-sonnet-4-6",
    max_tokens=16000,
    thinking={"type": "adaptive"},
    output_config={"effort": "high"},
    messages=[{"role": "user", "content": prompt}],
)
```

One argument is rewritten and one is added. The `model`, `max_tokens` and `messages` arguments carry over untouched. Expect the first request after the edit to miss the prompt cache, since thinking settings belong to the cached prompt.